Phase D of Task 5 in Anthropic's initiating-coverage skill builds Valuation Analysis, which is Section 4 and pages 31-40 of the DOCX report. It mixes copying Task 3's written analysis with inserting data from Excel. Claude uses the Read tool on `[Company]_Valuation_Analysis_[Date].md` and identifies its parts by markdown headers: DCF Analysis (discounted cash flow), Comparable Companies and Price Target. For quantitative tables it uses the XLSX skill on Task 3's Excel tabs, which were added to the financial model file from Task 2.